**A shorter path to treatment with oversight intact**

Shortening the path from identification to treatment without removing clinician oversight depends on two design choices. First, patients who meet the clinical criteria appear for review inside the workflows clinicians already use. Second, generated documentation accompanies them and links every finding to its source data. Anthropic's case study attributes this design to Qualified Health, whose patient-identification platform was built with Claude Sonnet 4.5.